An engineering lead at a small logistics company keeps his team's plan on a canvas. He wants a coding agent to work from that plan and report back what it has finished. When he opens an unfamiliar file, he also wants to know which part of the plan it answers to.

The Tree-Structured Planning plugin in the Claude marketplace addresses these needs for plans made with Tree-Structured Planning (TSP). According to its listing, it gives coding agents four abilities. They can read TSP plans, and they can route implementation work. They can record progress back to the canvas. They can also reverse-map code to its governing nodes, which means starting from the code and finding the plan nodes that govern it. Recording progress covers the lead's wish for reports, and reverse-mapping answers his question about the unfamiliar file. The listing points to https://treestructuredplanning.com for more information.